**Once Claude finds a case through Paxton Legal Research, what can I do with it beyond reading a summary?**

Paxton Legal Research, the Claude marketplace connector for U.S. legal research, gives you several ways to go past a search result. You can open the source links, and you can retrieve the full text of the source. For case law, you can also inspect citation relationships between cases and whatever status information is available. Paxton cautions that citation relationships and search results do not establish that an authority is controlling, current, or sufficient for a legal proposition, so treat that information as material for professional review.